**I'm curious about the "before" picture. What was going wrong at N26 that made the bank bring in Claude?**

The difficulty came from growth. Anthropic's N26 customer story says that as the digital bank rapidly scaled its customer base across multiple European markets, many essential processes remained manual, document-heavy and time-consuming. Rising volumes of customer interactions created bottlenecks that affected both customer experience and internal efficiency. Four kinds of work took more and more of the teams' time: classifying documents, extracting information, translating, and drafting materials based on complex multilingual sources. The story says N26 needed to fundamentally re-engineer those workflows so that service quality could keep pace with expansion.